Screenshot history in a Claude API computer use agent loop grows by roughly 1,000–1,800 input tokens per screenshot. It should be shortened before it reaches the API's limits on image count and request size, and the method depends on the model. On models with preserved thinking, use on-demand compaction, which is in beta, and avoid pruning, because removing older screenshots invalidates later thinking. On other models, pruning older screenshots is the recommended approach.